**Two things: can sandboxed commands in Claude Code send Apple Events on my Mac, and can I stop phone notifications while I'm sitting at my desk?**

Claude Code 2.1.181 added something for each. The `sandbox.allowAppleEvents` setting lets sandboxed commands send Apple Events on macOS. It is opt-in, so you have to turn it on yourself.

For notifications, the same release added the `CLAUDE_CLIENT_PRESENCE_FILE` environment variable. Point it at a marker file, and mobile push notifications are suppressed while you're at the machine.